**Is an email address acceptable for marking who sent a customer-billed request?**

No: email addresses, names and phone numbers are all ruled out, and the value has to be an opaque ID such as `u_52b8d0`. The question arises in Claude Platform's Linked billing beta because requests that a customer pays for use the profile ID of the customer's organization, which doesn't single out a person. To tell Anthropic which individual is behind one of those Claude API requests, put the opaque ID in `metadata.user_id`.